`action` is the body parameter of the Claude API's Create Action URL endpoint (`POST /v1/user_profiles/{user_profile_id}/action_urls`). Its type is `UserProfileAction`, and it specifies the action taken by the person who opens the URL that the endpoint creates. The value is a JSON object with a `type` field, as in this request body:

```json
{
  "action": {
    "type": "enroll_end_user"
  }
}
```